Every time Tomasz fixes a typo in Claude Code on his Windows laptop, one press of Backspace wipes out the whole previous word. He has started retyping entire phrases.

The cause is how the `0x08` byte, also written `^H`, gets interpreted. On Windows, Claude Code treats that byte as Ctrl+Backspace by default, unless `TERM_PROGRAM` is `mintty` or `TERM` is `cygwin`. On macOS and Linux it treats the byte as plain Backspace.

The environment variable `CLAUDE_CODE_BS_AS_CTRL_BACKSPACE` replaces that platform default. A value of `0` means plain Backspace and `1` means Ctrl+Backspace. Tomasz needs `0`, set in PowerShell before launching:

```powershell
$env:CLAUDE_CODE_BS_AS_CTRL_BACKSPACE = "0"
claude
```

That setting lasts for the terminal session. To keep it, he can put the variable under the `env` key in `~/.claude/settings.json`.